# A two-week cost plan for a Claude API product with no room for quality loss

This plan suits a product whose Claude API bill is too high and whose answers must stay as good as they are. All figures are from Anthropic's tests and published prices, so confirm them on your own traffic.

**Days 1 to 3: profile and cache.** In Claude Code, run the Claude API skill's profiling command before hunting for savings:

```text
/claude-api cost-optimize
```

It shows where tokens go and applies levers in order, caching first. Prompt caching, which reuses repeated context, costs no quality and is faster. It cut cost by a factor of 4.8 to 7.2 on a research agent and by 83% to 86% on a small triage agent.

**Days 4 to 5: choose the cache duration.** Count how often a turn follows a pause. At 1 turn in 10, the 5-minute default cost 54% more than the 1-hour duration. At 1 in 20, the two cost about the same.

**Days 6 to 9: apply three more levers that cost no quality.**
- Move work that can wait to the Batch API: 50% off, with results within 24 hours.
- Audit prompts against the model you run now: 14% saved on both upgrades tested, a quality gain on one, and fewer tool rounds.
- Ask for shorter answers: 39% fewer output tokens, about 13% lower cost, faster responses.

**Days 10 to 14: search.** With `cost-optimize` done, change to the directory containing your evaluation and let Claude Code run the search:

```text
/claude-api hillclimb
```